At two in the morning, an on-call operations technician at a hospital gets an alert that the network feels slow. He needs a quick picture of the firewall's condition: what the device is, the state of its high-availability setup, which sessions are open and how heavily the system is loaded.

His Palo Alto Networks PA-Series firewall is the kind of device that PanOS MCP, a plugin in the Claude marketplace, is built to control with AI. The first four tools on its listing match his questions by name:

- get_firewall_info for information on the firewall
- get_ha_status for HA (high availability) status
- get_active_sessions for active sessions
- get_system_resources for system resources

All four names begin with get, and the listing says that PanOS MCP supports read-only inspection. They are among the 117 tools that the listing counts.